Omar has written the first half of a dozen failure messages for the MCP server that gives Claude tools to manage his gym's class bookings. Describing each problem was easy. He keeps getting stuck on how to finish them, and "try again" doesn't suit most.

Anthropic's guide to writing tools recommends error messages that give Claude a specific next step. To choose that step for an MCP tool, Omar can ask who can fix the problem. There are three common answers:

1. Claude can fix it, as with an hour sent in the wrong format. The message explains how to correct the call.
2. The person using Claude has to decide, as when the gym is closed that day. The message tells Claude to ask that person.
3. Neither can fix it, as when the booking API is down. The message says what to tell the person, such as to try again later.